A fishing-charter app sends Claude a tide-lookup tool along with the question "When is high tide at the marina on Saturday?" The developer prints the text of the response and finds no tide time in it.

Nothing is broken. On the Claude API, when Claude determines that a tool call is needed, the response has `stop_reason: "tool_use"` and includes a `tool_use` content block. That block is a request for the app to run the tool. It holds three things: the tool name, a unique `id`, and the structured `input`.

With the Python SDK, where `tools` and `messages` hold the tool definition and the question:

```python
response = client.messages.create(
    model="claude-opus-5-6",
    max_tokens=1024,
    tools=tools,
    messages=messages,
)

if response.stop_reason == "tool_use":
    for block in response.content:
        if block.type == "tool_use":
            print(block.name, block.id, block.input)
```

The app runs its tide function with `block.input` and keeps `block.id` for the reply.